**Is `cargo add anthropic` enough for scripting customer-owned storage?**

*I assumed the crate came with everything switched on.*

Not for this job. Customer-owned storage, the Enterprise Frontier Safeguards feature (EFS, in beta) that keeps a workspace's Sealed Safety Data in a bucket in your own cloud account, is scripted through the Admin API. The Anthropic Rust SDK exposes its Admin API methods only after you turn on the `admin` feature:

```bash
cargo add anthropic --features admin
```

Enabling the feature gives you the methods, and you still have to authenticate. Put an access token with the `org:admin` scope in `ANTHROPIC_AUTH_TOKEN`, use an account with the admin role, and unset `ANTHROPIC_API_KEY`, which the SDK would otherwise send.